**How far back should I read the release notes?**

*I inherited a service that calls the Claude API and I've been asked to look for newer ways to speed it up. Do I read the release notes from the beginning, or only this month?*

Neither. Find out which model the code runs today and when that model was released, then read the Claude Platform release notes entries dated from that point on. Check the features overview page too, since it's the other place to spot features, models or settings you haven't tried.

Both pages are long, so save them and search instead of reading top to bottom. When you report back, state which pages you scanned and the span of dates you actually read. Anything you find still has to pass your eval.